A binder design campaign may already have its final set of designs before any validation skill comes to light. In that situation the checks are still run, in the listed order, on that final set, and the dossier discloses that they were applied post hoc, meaning after the fact. This instruction is given by the binder-gauntlet skill in the anthropics/life-sciences repository, a validation and developability method for de novo designed protein binders.